**One shell for both the CLI and Compose**

An agent that sets up self-hosted Claude Managed Agents from a single shell faces two opposite mistakes. If an `ant` command lacks `ANTHROPIC_BASE_URL` and `ANTHROPIC_API_KEY`, the request goes to the hosted service, so a shell that forgets variables must set both again each time. If a `docker compose` command sees the shell's values, they are passed on to the server. The guard against the second mistake is to start every Compose command with `env -u ANTHROPIC_BASE_URL -u ANTHROPIC_API_KEY -u ANTHROPIC_AUTH_TOKEN`.